**Q: My notes show the API type for the TRES Finance Revaluation report as `REEVALUATION`, with two E's. Did I copy that correctly?**

You did. The catalog in the `tres-report-advisor` skill of the TRES Finance plugin for Claude Code gives the API type as `REEVALUATION`, although the report itself is named Revaluation. It belongs to the Reconciliation Reports category and exports a single raw_data tab. Alongside Asset Name/Symbol and Wallet Name, its key columns are Cost Basis ($), Fair Market Value ($), Unrealized Gain/Loss ($), Impairment ($), Impairment Recovery ($) and Accounting Standard.